**Q: Do any of the Claude Commerce Agents examples deal with fees? We sell phone plans, and a friend of mine does ticketing.**

Two verticals in the anthropics/commerce-agents repository do, both for fictional companies. Each has a customer storefront and a staff portal.

`examples/telecom/` is ACME Mobile. The storefront shows account context, a plan matrix and server-authored fee disclosures. The portal covers plan mix, price moves that state the lines affected, and protected regulated fees.

For your friend, `examples/entertainment/` is ACME Tickets. Its storefront has timed holds, waitlists, transfers, a venue map and all-in fee disclosures, and its portal handles event pacing, hold releases that add real capacity, and fee-preserving price moves.